The agent API of Claude Managed Agents (`/v1/agents`) has a flat shape. Fields such as `model`, `system` and `tools` sit at the top level of the agent object, and no `agent:{}` sub-object wraps them. A minimal JSON body for an agent, the persisted configuration that sessions reference, therefore looks like this:

```json
{
  "name": "Research assistant",
  "model": "claude-opus-5-6",
  "system": "You summarize technical reports."
}
```